**What do I need before starting the Claude Cookbook classification notebook? I see VoyageAI mentioned, so do I have to get a second API key?**

You don't. In the Claude Cookbook guide "Classification with Claude" (published May 19, 2024), the VoyageAI API key is optional, because the embeddings that the guide uses are already computed for you. Embeddings are the representations of the training examples that the guide stores in a vector database for similarity search.

Three prerequisites are not marked optional:

- Python 3.11 or later, with basic familiarity with the language.
- An Anthropic API key.
- An understanding of classification problems.

With those three in place, you can follow the guide as it builds a classifier that sorts insurance support tickets into 10 categories.